**408 responses, backoff and retry counts in anthropic-sdk-typescript**

A 408 Request Timeout became a case that the client of Anthropic's TypeScript SDK retries on 2023-10-11, the day it also learned to handle a date in `retry-after`; both came in version 0.6.5. Exponential backoff replaced the earlier retry behavior on 2023-10-24 in version 0.8.0. A header carrying the retry count, which the caller may override, was first sent on 2024-10-04 in version 0.28.0.